**Q: I'm an Owner on our Claude Team plan. Can I download all of our company's Claude data?**

Not as an Owner. Organization data exports in Claude are limited to Primary Owners of Team and Enterprise plans, so the person who holds the Primary Owner role has to run it. The export covers two things: the organization's conversation data and its user data.

As an Owner, you do have a related control. Both Owners and Primary Owners can turn on a setting that lets members export their own chats. For a full organization export, though, ask your Primary Owner to start it from Organization settings > Data and privacy.